Three business days is the deadline for clearing someone out of a workspace that has Red Team Access or Specialized Access in Anthropic's Cyber Verification Program. It applies when an Approved User (a person approved to work under the grant) leaves the organization, and equally when that person is reassigned. Removing the person alone is not sufficient, because their workload identities have to come off the Granted Workspace too. The program lists this duty as Offboarding.